# LLM judges in evals for Claude

An eval is a test that models take. It consists of realistic inputs, an expected answer for each input, and a way to grade what each model returns. Anything that does the grading is a grader, and three kinds exist. Code suits answers that an exact check can settle. An LLM judge, a second model that reads an answer and decides whether it is right, suits answers where two different sentences can both be correct. People suit answers that come down to judgment.

Claude Academy's eval lesson illustrates the middle case with Meridian, a fictional engineering consultancy whose prompt extracts fields from monthly project reports. One field, `top_risk`, holds a sentence. Code has no way to tell whether two differently worded sentences name the same risk, so that field goes to the judge.

A judge works much like a teaching assistant marking an essay question, and like the assistant it needs a grading guide. In an eval the guide is called a rubric: a written set of rules that says what counts as correct and what counts as incorrect. A rubric should be detailed and clear.

The judge's decision about a single answer is its verdict. Verdicts become a score only when code can count them, so their shape has to be predictable. Structured outputs supply that predictability. The request carries a JSON schema, which describes the fields that the JSON may hold and what can go in each one, and the response has to match the schema.